**Q: What details does the clinical-trial-protocol skill show about my draft when it's ready?**

After Step 4 completes successfully, the clinical-trial-protocol skill in Anthropic's anthropics/healthcare repository displays a Protocol Completion Menu. It lists four values taken from the saved metadata: study design, sample size, primary endpoint and study duration. It also gives the path of the draft file and that file's size in KB. This part of the menu template reads:

```
Protocol Details:
  • Study Design: [Design from metadata]
  • Sample Size: [N subjects from metadata]
  • Primary Endpoint: [Endpoint from metadata]
  • Study Duration: [Duration from metadata]

Protocol file: waypoints/02_protocol_draft.md
File size: [Size in KB]
```

Below these details, the menu offers the choice to review the protocol, concatenate it or exit.